A sports league's developer moved the service that reviews staff requests to Claude onto a new hostname and left a 301 redirect at the old address. Afterwards, prompts that the service would have refused were going through.

With Inference hooks, available only to Claude Enterprise organizations, Anthropic does not follow redirects from the AI security server. A redirect is a non-200 status, and every non-200 status is a webhook failure. So are timeouts, unreachable endpoints, and response bodies that are unparseable or oversized. None of these is ever read as a deny. The organization's failure handling setting takes over and determines whether the request or file is blocked or continues uninspected. The administrator should configure the new URL directly. A refusal must arrive as HTTP 200 with a verdict body:

```json
{
  "action": "deny"
}
```